"Building with MCP and Claude Code: Sentry's 0 to 1 Story" is a webinar hosted on claude.com and available on demand. Its three featured speakers are David Cramer, CPO and Co-founder of Sentry; Jeremy Hadfield, who works in Applied AI at Anthropic; and Ilana Nathans of Anthropic's GTM team. Together they share real-world implementation stories and practical strategies involving Model Context Protocol (MCP) and Claude Code.